**Can one field accept either a string or an object?**

Sometimes the origin is just a code like "JFK", and sometimes it's a full airport record. Does a schema in the Anthropic Ruby SDK force me to pick one type?

**Answer:** You don't have to choose. `Anthropic::UnionOf[Type1, Type2]` gives a field of an `Anthropic::BaseModel` several possible types.

```ruby
class Airport < Anthropic::BaseModel
  required :code, String
  required :name, String
end

# inside another Anthropic::BaseModel subclass
required :origin, Anthropic::UnionOf[String, Airport]  # Either "JFK" or Airport object
required :value, Anthropic::UnionOf[Integer, String]   # Either 42 or "42"
```

Unions also give you a way to allow `nil`. Adding `NilClass` as a member, in the form `Anthropic::UnionOf[..., NilClass]`, constructs an arbitrary nilable type. For instance, this type accepts a string or nil:

```ruby
Anthropic::UnionOf[String, NilClass]
```